**Ninety days on the MCP tunnel proxy's TLS cert doesn't match our rotation cycle. Is it hard-coded?**

It's a default you can override. MCP tunnels on Claude Platform (research preview) include a `setup` binary in the `mcp-proxy` image, and its `--cert-duration` flag controls the server certificate's validity period. Both subcommands accept it: `setup init` for the certificate it generates and `setup renew-cert` for a replacement. Each defaults to `2160h`, which is 90 days. A 30-day certificate on Docker Compose looks like this:

```
docker compose run --rm setup renew-cert --output dir:/path --cert-duration=720h
```

The flag concerns the server certificate that the proxy presents.